A developer who sends requests through the Messages API or the Message Batches API, works in the Claude Console's Playground, runs Claude Managed Agents, or builds with the Claude Agent SDK can pay for that usage with credit from a Claude subscription. The choice of model is open, as long as the model is available on the Claude Platform. The credit is the monthly API credit included with Max, Ultra, and Team plans.